A clean redline in ninety seconds, produced after typing `/nda-triage` in the Claude Cowork desktop application, is Anthropic's illustration of a first session that makes a lawyer more likely to come back. The opposite case is a lawyer unsure what to do or what outcome to aim for, who probably will not reopen Cowork. For that reason, Anthropic's Claude for legal adoption roadmap tells teams to have their pilot champions use pre-configured plugins from the start.